Transcript quotes on an extra hillclimb results page are restricted to lines that `change.md`, the file describing a round's change, already quotes. The page is a static HTML file built beyond `report.html` for an eval hillclimb, in which a Claude app is improved over successive rounds. A script builds it, because the session that proposes the changes reads no transcripts itself.